**I thought localhost was always exempt when you disable `browserExternalPageTools`. So why can't Claude touch my localhost page in Cowork?**

The exemption is narrower than that. `browserExternalPageTools` is a managed setting for the Claude desktop app that, when set to `"disabled"`, keeps Claude's tools off external pages in the Browser pane. What keeps working with Claude's tools is the local dev server preview in the Code tab.

Cowork and chat are treated differently. With the setting disabled, Claude in those parts of the desktop app can't use its tools on pages in the built-in browser, and that covers localhost pages too. If you need Claude to work with a local dev server preview under this setting, use the Code tab.